The Usage and Cost Analytics API can report Claude Managed Agents (beta) session usage broken down in two ways. Grouping by `agent_id` gives usage for each agent, and grouping by `session_id` gives usage for each session. It is a different API from the legacy Usage and Cost API, whose usage report also includes session usage.